# Glossary: fields in the Claude Models API response

The List Models endpoint (`models/list`) describes each available Claude model, so software can look up limits and features programmatically.

**`max_input_tokens`, `max_tokens`.** These are the token limits returned for every available model.

**`capabilities`.** This object, also present for every model, holds the feature flags defined below.

**`line`.** This names the model line. Claude Opus 4.5 and Claude Opus 4.6 both report `opus`, and a model outside any line reports `null`. Use it for grouping rather than parsing `id`, and allow for new values, since Anthropic might add lines.

**`server_tools`.** This covers two tools, web search and code execution. Other server tools, such as web fetch, are outside its scope. `server_tools.web_search.supported` or `server_tools.code_execution.supported` is `true` once the model accepts at least one version of that tool, which may not be every version. `server_tools.supported` needs just one of the two tools. Organization settings can still cause a failure; an administrator can disable web search, for instance.

**`code_execution` (top level).** This answers a separate question: can code that Claude runs in the code execution tool call the request's other tools, as in programmatic tool calling? Claude Haiku 4.5 reports `false` here and `true` for `server_tools.code_execution.supported`.

**`async_tools`.** This reports support for async tools, which let you answer a slow tool call right away and deliver its result later. With `async_tools.supported` set to `false`, a 400 error follows any request carrying the `wait_20261101` tool or a `tool_result` block with `status: "running"`. A `true` value doesn't prevent every rejection: examples include a call that can't be async and an organization with HIPAA readiness enabled.